**Letting Anthropic use one Azure key without opening the vault**

Before Claude Platform or Claude Enterprise can protect data with your own Azure Key Vault key, a feature called customer-managed encryption keys (CMEK), Anthropic's application needs permission on that key. The grant belongs on the key itself, so its scope is the vault ID followed by the key's path. In these Azure CLI commands, `<sp-object-id>` is the `id` of Anthropic's service principal:

```bash
VAULT_ID=$(az keyvault show --name <your-vault-name> --query id -o tsv)

az role assignment create \
  --role "Key Vault Crypto Service Encryption User" \
  --assignee-object-id <sp-object-id> \
  --assignee-principal-type ServicePrincipal \
  --scope "${VAULT_ID}/keys/<your-key-name>"
```

The role being assigned is Key Vault Crypto Service Encryption User.